**What does automatic tunnel certificate renewal depend on?**

Two things are enough: the CA kept in the Secret, and the Kubernetes RBAC permissions granted by the Anthropic Helm chart. No API request is involved, since signing happens locally with that existing CA. The new server certificate goes live without restarting the Deployment, as the proxy picks it up from the mounted Secret by hot reload. The component with this behavior is the cert-renew job, which exists only when a Claude Platform MCP tunnel (research preview) is deployed with programmatic access through Workload Identity Federation.